# Design note: Claude Code mods and fresh copies of the hooks module

The code of a Claude Code mod lives in a hooks module, and Claude Code can load that module more than once in a session. Each reload creates a fresh copy, and the mod's `session.start` hook runs again in it.

**Why copies get replaced.** A crash of the hooks worker is one trigger. The worker is a single thread shared by installed mods. When it stops responding or crashes and the fault is traced to one mod, perhaps a hook with a loop that never awaits, that mod is unloaded with a line like `first-mod was unloaded: it crashed the hooks worker`, and its hook needs fixing. Once a crashed worker is replaced, modules can be loaded again.

**Calls that aren't repeated.** If `session.start` had already made a `$.prompt.submit`, `$.command.run`, or `$.agent.spawn` call, the repeat resolves with the first run's result. Claude Code reports it:

```
first-mod: its session.start ran again in a fresh copy; the $.prompt.submit call it had already made was not made again
```

The rest of the hook runs normally, and nothing needs fixing. Before v2.1.292 the call did run again, which submitted the prompt, ran the command, or started the subagent twice.

**Code left in the old copy.** A hook that hasn't returned yet can still be running in the replaced copy. An agent registration from there is rejected with `$.agent.register refused: the hooks module that made the call is no longer loaded (it was reloaded or removed)`, and the agent isn't registered. Unless the hook catches the rejection, it fails and gets skipped.

**Placement.** Put `$.agent.register` in `session.start`. That hook runs in every fresh copy after a reload, so the registration comes from the copy that stays loaded.